**Q: When a pull request to anthropic-sdk-python breaks something in `CLAUDE.md`, the reviewer is supposed to cite the actual rule, right?**

Yes. The REVIEW.md file in anthropics/anthropic-sdk-python tells reviewers to report a violation of the repository's `CLAUDE.md` as Important and to quote the rule that was broken.

Two related items get the same Important rating. One is a new public name, parameter or option that the pull request (PR) description does not list, so every addition to the public surface has to appear in the description. The other is a behavior change that still applies with the PR's feature switched off: if behavior differs even when the new feature is disabled, the reviewer reports it.